Guessing which part of a prompt broke caching between two turns became unnecessary on May 13, 2026. The Claude API could instead name the spot where the cache prefix diverged from the previous turn, returning it as `cache_miss_reason`. Two additions to the Messages request enabled this: the beta header `cache-diagnosis-2026-04-07` and the parameter `diagnostics.previous_message_id`. The feature was released in beta under the name cache diagnostics.